# How to inspect a Claude Code mod before approving it

A mod is a plugin that runs code inside Claude Code. As an administrator, you can learn what one is capable of without executing it.

1. **Use Claude Code v2.1.323 or later.** On these versions, a long list in the output carries on over additional lines that repeat the same label.

2. **Run the validator in your shell**, giving it the plugin's directory:

   ```bash
   claude plugin validate ./some-mod
   ```

3. **Reject the mod if the command fails.** Some failures don't prevent a mod from loading, so a failed validation is grounds to withhold approval.

4. **Read all the `hooks:` and `calls:` lines**, not just the first of each. They look like this:

   ```text
     ❯ ./register.js hooks: session.start, tool.call, ui.render{component=Pane} (default matcher key: plugin)
     ❯ ./register.js calls: $.fs.read, $.http.fetch, $.store.set, $.ui.open
   ```

5. **Interpret `hooks:` as the events delivered to the mod.** The mod above receives `session.start`, `tool.call`, and `ui.render` for the `Pane` component. The note `default matcher key: plugin` describes the hook just before it, and says that this hook skips other mods' controls and drawings.

6. **Interpret `calls:` as the mods API methods the code invokes.** The mods API is written `$`, and it is the mod's path to files, processes, and the network. The mod above calls four methods, among them `$.fs.read`, which reads files, and `$.http.fetch`, which makes network requests.

If a mod uses the mods API in a form that `claude plugin validate` cannot read, Claude Code refuses to load it.